# The Product Counsel Practice Profile in claude-for-legal

Anthropic's GitHub repository anthropics/claude-for-legal includes a Product Counsel plugin named product-legal. The plugin keeps a practice profile, a config file describing how a company's product lawyers work, which is first built by a cold-start interview. The plugin's customize skill, invoked as `/product-legal:customize`, lets a user change one item in that profile without repeating the whole interview and without hand-editing YAML.

The skill presents the profile as a map of eight areas.

**Company / who you are** holds the name, industry, jurisdictions, stage, practice setting and product surface area.

**Launch review process** records how launches come in (Jira, Linear, Asana or a doc), the review SLA, launch tiering and the PRD location.

**Review framework** lists the categories that launches are reviewed against, such as privacy, IP, safety, claims, regulatory, accessibility and security, along with how deep the review goes on each one.

**Risk calibration** states what counts as a "P0 blocker", what "needs a real look" and what is "fine" at the user's own company. Examples anchor each label.

**Marketing claims** captures the posture on puffery versus substantiated claims, the framing of comparative claims, superlatives and house rules for AI-feature claims.

**People** names product partners by surface, the escalation chain (manager, GC, risk committee) and the marketing counterpart.

**Workflow** covers matter workspaces, the cadence of the launch-radar watcher and the launch review template.

**Integrations** shows the status of Jira, Linear, Asana, Slack and document storage, together with fallbacks.